`phone:read:list_call_queues`, with an `:admin` or `:master` suffix, is the granular OAuth scope for two Zoom Phone endpoints, List call queues and List call queue analytics. It is not the scope listed for Get call queue recordings, which uses `phone:read:list_call_queue_recordings:admin` or `phone:read:list_call_queue_recordings:master`. These mappings come from the scopes reference in the Zoom plugin, a partner-built Claude plugin in anthropics/knowledge-work-plugins.